**Q: Worried about downtime here. Once a change to our Active Linked billing app is with Anthropic's reviewers, do paying customers get disconnected?**

They don't. For a live Linked billing app (Claude Platform OAuth, in beta), every customer who linked before the change remains linked, and the requests that you bill to their organizations continue to work. Those customers also see the edit early, because it takes effect the moment the Claude Console saves it rather than when the review ends. The risk is unlinking. A customer who unlinks before Anthropic approves the change can link again only through a person on your app's **Test users** list, so discourage disconnecting until approval arrives.